# Troubleshooting a Failed Get a Model Request

**Symptom:** a call to Get a Model, the Claude Models API endpoint at `GET /v1/models/{model_id}`, returns an error in place of the model's record.

**Check 1: identify the error code.** If the HTTP status is 400, open the response body and read `error.details.error_code`. Get a Model has two listed codes, `claude_code_key_creator_not_member` and `organization_on_hold`. Both arrive with status 400, so the status alone cannot tell them apart. Like any other method, Get a Model can also return the Claude API's general HTTP errors.

**Check 2: on Claude Platform on AWS, compare your request with the reference form.** The region appears twice, once in the host and once in the AWS SigV4 signing string. The command also passes an access key pair, a session token and a workspace ID header.

```bash
curl https://aws-external-anthropic.$AWS_REGION.api.aws/v1/models/$MODEL_ID \
    -H 'anthropic-version: 2026-10-21' \
    --aws-sigv4 "aws:amz:$AWS_REGION:aws-external-anthropic" \
    --user "$AWS_ACCESS_KEY_ID:$AWS_SECRET_ACCESS_KEY" \
    -H "x-amz-security-token: $AWS_SESSION_TOKEN" \
    -H "anthropic-workspace-id: $ANTHROPIC_AWS_WORKSPACE_ID"
```

**Check 3: on Google Cloud (Anthropic managed), inspect the URL and the token.** Here the workspace ID belongs in the path along with the project, the location segment is `global`, and `/invoke` comes before `/v1/models`. Authentication uses the access token that `gcloud auth application-default print-access-token` prints.

```bash
curl https://claude.googleapis.com/v1/projects/$ANTHROPIC_GOOGLE_CLOUD_PROJECT/locations/global/workspaces/$ANTHROPIC_GOOGLE_CLOUD_WORKSPACE_ID/invoke/v1/models/$MODEL_ID \
    -H 'anthropic-version: 2026-10-21' \
    -H "Authorization: Bearer $(gcloud auth application-default print-access-token)"
```

On either platform, confirm that each shell variable in the command holds a value, including `MODEL_ID`.